**Worked example: from applying the unified HIPAA configuration to the first cloud scheduled task**

A Claude Enterprise organization is on the Claude Code and Cowork (local mode) HIPAA configuration and wants scheduled tasks that run in the cloud. These require the unified HIPAA configuration, an organization setting that only the Primary Owner can apply and that cannot be undone.

**9:00.** The Primary Owner applies the configuration. Audit logs record administrative changes such as this one, though they contain no session content.

**9:10.** An Owner opens Organization settings > Data and privacy and sees the unified HIPAA configuration shown as applied. A colleague points to an older HIPAA label as proof. For an organization that was already on the local mode configuration, that label does not confirm the move, so the Owner disregards it.

**9:30.** A member asks to use protected health information (PHI) in a cloud task. The answer is no, because the cloud check has two parts and neither is met: at least one hour must have passed, and an Owner must have turned on the feature.

**9:45.** The Owner reviews the existing Claude Code routines, since they will resume on their own once scheduled tasks are on.

**10:05.** With the hour over, the Owner turns on unified Claude, which combines chat and Cowork. Skipping this step would make cloud tasks created in chat or Cowork fail.

**10:10.** The Owner goes to Organization settings > Capabilities > Remote sessions. This organization sees Routines there instead of Scheduled tasks, and the Owner turns it on. PHI stays out until all the checks that apply have passed.